Customer-managed encryption keys (CMEK), zero data retention (ZDR) for Claude Code, and HIPAA-ready Enterprise plans are data-handling settings under which Anthropic still stores Security posture attestations, the claude.ai records of an organization's standing on security controls. None of the three shortens the storage time of an attestation's fields or of a saved comment, which is the written answer kept with it. With ZDR for Claude Code, the fields are stored and the comment is stored too.